**Q: Is `user.message` the only user-side event in a Managed Agents session?**

No. Managed Agents sessions (beta, Claude API) have six event types with the `user.` prefix:

- `user.message`
- `user.interrupt`
- `user.tool_confirmation`
- `user.custom_tool_result`
- `user.tool_result`
- `user.define_outcome`

A separate `system.message` type exists as well, outside the `user.` prefix. Note that `user.custom_tool_result` and `user.tool_result` are distinct types, so filtering on one doesn't name the other. Any of these strings works as a value for the `types[]` filter on `GET /v1/sessions/{session_id}/events`, the List Events endpoint, where it matches the `type` field of the events that come back.